# Design note: two routes to BAA coverage for Claude Code

In a Claude Enterprise organization that has the HIPAA configuration applied, a Claude Code session can fall under the Business Associate Agreement (BAA) with Anthropic in two different ways. They rely on different settings in different organizations.

**Route 1: the HIPAA configuration.** This Claude Enterprise organization setting covers Claude Code (local mode) and Cowork (local mode). Local mode refers to sessions on a member's own computer: Claude Code in the terminal or in the Code tab of Claude Desktop, and Cowork in Claude Desktop. For the terminal, the member signs in with a Claude Enterprise account, and Claude Code connects directly to Anthropic.

**Route 2: zero data retention (ZDR).** A member can instead run Claude Code with a Claude Console API key. Such sessions are available, but they run without the HIPAA configuration. They are covered when the Claude Console organization has ZDR enabled, and that coverage comes from ZDR alone.

**The case that neither route reaches.** An API key from a Claude Console organization without ZDR also works in Claude Code. The session has no HIPAA configuration and no ZDR, so it is not covered. Because working and being covered are separate matters, the fact that a key runs a session says nothing about whether protected health information (PHI) may be processed in it. Before PHI is involved, the ZDR status of the key's Claude Console organization needs to be confirmed.

For contractual purposes, the Implementation Guide for HIPAA Entities on the Anthropic Trust Center holds the list of Eligible Services.